Vault IAM actions on Claude Platform on AWS govern vaults, the Claude Managed Agents resources that hold credentials. Each action authorizes the top-level vault route shown beside it:

| IAM action | Route |
| --- | --- |
| `CreateVault` | `POST /v1/vaults` |
| `ListVaults` | `GET /v1/vaults` |
| `GetVault` | `GET /v1/vaults/{id}` |
| `UpdateVault` | `POST /v1/vaults/{id}` |
| `ArchiveVault` | `POST /v1/vaults/{id}/archive` |
| `DeleteVault` | `DELETE /v1/vaults/{id}` |

All six are in the `aws-external-anthropic` IAM namespace.